**First week with Claude. A code reviewer asked whether my model string is "an alias or a snapshot", and I thought a model just had one name. What should I read?**

Read "Model IDs and versioning" in the Claude Platform docs: https://platform.claude.com/docs/en/about-claude/models/model-ids-and-versions. Claude model naming involves three concepts, namely model IDs, aliases and pinned snapshots, and that page explains how each of them works, which is what your reviewer is asking about.

One model can also carry different IDs depending on the platform. Claude Fable 5 is `claude-fable-5` on the Claude API, Microsoft Foundry, Claude Platform on AWS and Claude Models on Google Cloud (Google managed or Anthropic managed). It is `anthropic.claude-fable-5` on Amazon Bedrock and `global.anthropic.claude-fable-5` on Amazon Bedrock (bedrock-runtime).